**I planned to attach a user profile ID to every single Claude call on Amazon Bedrock. Any reason not to?**

There are two exceptions. Claude Opus 4.1 is the one model on Amazon Bedrock that doesn't accept a user profile ID, and a request to it that carries the ID can fail with a `400`. Every other model accepts it. Batch inference jobs are the second case: leave the ID out of those too.

If a shared helper adds `user_profile_id` to your requests, have it skip Claude Opus 4.1 calls and batch inference jobs. Expect a gap in attribution as a result, since a request sent without the ID isn't attributed to any end customer.